**Start to finish, what are the steps to evaluate an MCP server with the mcp-builder skill?**

The mcp-builder skill in Anthropic's anthropics/skills repository lays out four steps. First, create an XML evaluation file, such as `my_evaluation.xml`, made of `<qa_pair>` elements that each hold a question and its answer. Second, install the dependencies and export your Anthropic API key:

```bash
pip install -r scripts/requirements.txt
export ANTHROPIC_API_KEY=your_api_key
```

Third, run `scripts/evaluation.py` against the MCP server:

```bash
python scripts/evaluation.py \
  -t stdio \
  -c python \
  -a github_mcp_server.py \
  -e GITHUB_TOKEN=ghp_xxx \
  -o github_eval_report.md \
  my_evaluation.xml
```

Fourth, review the report, which in this example is saved as `github_eval_report.md`.